# Decision Guide: Is This Task a Fit for a Claude Code Dynamic Workflow?

Dynamic workflows, introduced in Claude Code on May 28, 2026, distribute a task across parallel subagents and check the results before returning them. Anthropic positions them for problems too big for one pass by a single agent, especially in complex, legacy codebases. Its examples are a bug hunt across an entire service, a migration that touches hundreds of files, and a plan to be stress-tested from every angle before you commit to it.

**Does the task mean searching a whole codebase?** Anthropic reports that early access users and its own teams ran codebase-wide bug hunts, profiler-guided optimization audits, and security audits. Claude searches a service or repo in parallel, then runs independent verification on every finding so that the report surfaces real issues. Hardening passes take the same shape, covering auth checks, input validation, and unsafe patterns across an entire codebase.

**Is it a large migration or modernization?** Anthropic says Claude can handle framework swaps, API deprecations, and language ports spanning thousands of files, end-to-end.

**Would a wrong answer be costly?** For critical work that needs checking twice, a workflow gives Claude independent attempts at the problem, along with adversarial agents that work to break the result before you see it.

**Do you know what it will use?** A workflow can consume substantially more tokens than a typical Claude Code session. Anthropic's recommendation is to try a scoped task first and see what usage looks like for your work. On the first trigger, Claude Code displays what is about to run and asks for confirmation.